**Claude Science and GPU models**

Claude Science lets Claude run scientific models on a GPU in two ways. When you connect your own compute and it has an NVIDIA GPU, Claude can run AlphaFold2, Boltz-2, DiffDock-L, ESM-2, Borzoi, scGPT, and other models. Claude can also run those six named models through the connector of a cloud GPU service, a connector being what lets Claude use an outside service. That service bills you for the use.